A food safety auditing app turned on background batch jobs for its inspection agent and was surprised to see the agent also handing tasks directly to helpers, which nobody had requested.

That comes from the defaults in Claude Managed Agents (beta, header `managed-agents-2026-04-01`). When `multiagent.type` is `"multiagent_20261001"`, two settings start enabled: `workflows`, where the agent writes a program that runs many agents in the background, and `subagents`, where it delegates tasks itself. The third setting, `advisor`, a model the agent consults for guidance, starts disabled. Enabling `workflows` does not switch delegation off, so a workflows-only agent has to disable `subagents` explicitly:

```json
{
  "multiagent": {
    "type": "multiagent_20261001",
    "workflows": { "type": "enabled" },
    "subagents": { "type": "disabled" }
  }
}
```

On Amazon Bedrock the `multiagent` block takes only the `coordinator` type, so this configuration isn't available there.